React Native Meeting Embed, a use case in the partner-built Zoom plugin for Claude, defines a skill chain with two links. First comes `meeting-sdk/react-native`, which covers the wrapper APIs and platform setup for the Zoom Meeting SDK in React Native. Second comes `zoom-oauth`, which covers backend token handling for two tokens: the SDK JWT that the backend issues to the mobile client, and the ZAK used when a host starts a meeting.